The on-call runbook for a parking-permit chatbot includes a home-made script, `watch.sh`, that takes a Claude Managed Agents stream path and prints events. An engineer appends the option for incremental text, types the path without quotes, and the command misbehaves before any request is sent.

The cause is the shell. Live previews, which deliver assistant text while the model is generating, are requested with the `event_deltas[]` query parameter, and a bare `[]` is a glob pattern. There are two remedies: quote the URL, or percent-encode the brackets as `%5B%5D`.

```bash
# quoted
./watch.sh "/v1/sessions/$ID/events/stream?event_deltas[]=agent.message"

# brackets percent-encoded
./watch.sh "/v1/sessions/$ID/events/stream?event_deltas%5B%5D=agent.message"
```

The same care applies to a thread's own stream, `GET /v1/sessions/{sid}/threads/{tid}/stream`, which accepts the parameter too.